Six checks in total confirm a Claude Enterprise MCP tunnel release: signature and provenance for each of three artifacts, referenced by digest.

```text
us-docker.pkg.dev/anthropic-public-registry/charts/tunnel@<chart-digest>
us-docker.pkg.dev/anthropic-public-registry/images/tunnel-gateway@<gateway-digest>
us-docker.pkg.dev/anthropic-public-registry/images/tunnel-client@<client-digest>
```

The first reference is the Helm chart, and the other two are the stack's images. Signatures are checked with `cosign verify`, and provenance with `cosign verify-attestation --type slsaprovenance1`. Both commands also take the `--certificate-identity-regexp` and `--certificate-oidc-issuer` flags, and the tool must be cosign 3 or later.